**Where in the response does Claude put the note that introduces a tool call? I looked inside the `tool_use` block and found nothing.**

It isn't part of the `tool_use` block. On the Claude Messages API, with a supported model such as `claude-fable-5-2`, that note is a progress update, and it arrives as a thinking block of its own, directly ahead of the tool call that it introduces. By default the block holds no text, which is why an app that renders only text blocks seems to say nothing between calls.

To fill it in, set `thinking.display` to `"updates"` and send the `thinking-display-updates-2026-08-18` beta with the request, since the setting is in beta. Then read the text from the thinking block that precedes the call. Claude can skip an update, so some calls have none.